**I tried `msg.role` on something I got from `get_session_messages()` in the Python Agent SDK, and I can't find that field. What are the fields actually called?**

The role lives in `type`. Each item returned by `get_session_messages()` is a `SessionMessage` with six properties:

- `type`: the message role, either `"user"` or `"assistant"`.
- `uuid`: a unique identifier for the message (`str`).
- `session_id`: the session identifier (`str`).
- `message`: the raw message content, typed `Any`.
- `parent_tool_use_id` and `parent_agent_id`: both `str | None`, filled in for certain subagent messages. `parent_agent_id` requires Python Agent SDK 0.2.140 or later.

```python
from claude_agent_sdk import get_session_messages

for msg in get_session_messages("550e8400-e29b-41d4-a716-446655440000"):
    if msg.type == "assistant":
        print(msg.uuid, msg.message)
```